A new hire in the treasury team opens Excel and can't find the Claude button that his colleagues use. He files a ticket, and Tomasz on the help desk has to work out why this one person is missing the Claude Office add-in.

For an add-in that is not in a user's ribbon, the debug command of Anthropic's claude-for-msft-365-install plugin points to the assignment list. Tomasz opens M365 Admin Center, goes to Integrated apps, selects the add-in and opens the Users tab. He is checking whether the user, or a group that the user belongs to, is assigned.

Nested groups aren't supported. If the new hire sits in a treasury group that is itself a member of the assigned group, that membership doesn't count, so the user or his own group has to be assigned.